**No invented values in report charts**

Fabricated values are never acceptable in the charts of a single-company earnings preview, such as those showing quarterly revenue, margin trends or stock performance against competitors. Each plot must be filled with data actually returned by MCP tool calls, which in this workflow go to the S&P Global MCP (`kfinance`) or the Kensho Grounding MCP (`search`). The requirement is one of the writing guidelines of earnings-preview-single, a skill within the partner-built S&P Global plugin in anthropics/financial-services.